**`updateSettings()` in the TypeScript Agent SDK**

`updateSettings()` is a method on the `Query` object of the TypeScript Agent SDK (`@anthropic-ai/claude-agent-sdk`). It writes a single allowlisted key to a settings file on disk, so later sessions that load the same settings source pick up the value. The value must be a string. Every source allows exactly one key: `"localSettings"` takes `outputStyle`, and `"userSettings"` takes `effortLevel`. The `"userSettings"` source requires TypeScript SDK v0.3.277 or later. A request that carries any other key is rejected.